**Prompt engineering techniques to apply after the baseline**

Prompt engineering techniques come into play once you have a baseline, meaning the evaluation score of your initial prompt. Claude Academy's "Claude with Amazon Bedrock" course recommends applying them systematically and names these examples:

- Being more specific
- Adding output formatting requirements
- Using structured prompts
- Implementing multi-shot examples

Each technique should improve the evaluation score, which gives you measurable progress toward your goal.